Logs from a home-brewing recipe assistant fill with `model_binding_mismatch` entries every time a chat moves from Claude Fable 5.1 to an older Claude model. The developer files a bug against the code that assembles the transcript and hunts for an accidental edit.

These entries don't point to a harness bug. On an older model's turns, `model_binding_mismatch` means that the conversation was routed to a model that cannot read its thinking blocks, so the Claude API dropped them. Editing history won't help; the remedy is a routing decision.

Report the cases as "reasoning lost by routing", counting conversations and turns affected, and keep that figure beside but separate from prefix breaks, the failures caused by changed earlier content. The product owner can then decide. Still scan every turn: a downgrade can hide a real edit, which surfaces on the next Claude Fable 5.1 turn.